**Context pollution and compounding costs**

Context pollution, in the Claude Cookbook tutorial "Automatic context compaction" (November 24, 2025), means that results from a finished task remain in Claude's context while the agent works on the next one. The example is a support agent on the Anthropic Python SDK tool runner: Ticket A's classification and drafted response are still present during Ticket B. Compounding costs follow from the same accumulation, since by the fifth ticket every API call carries the data of all four earlier tickets. Both problems apply when the history is never compacted, meaning replaced by a summary.